Marcus manages a team of backend developers who tag Claude with one-line asks and get uneven results. He wants them to phrase single jobs better first, and then to hand Claude bigger and longer-running responsibilities.

Claude Academy's course "Introduction to Claude Tag" teaches these skills in that same order. The part "Run one task well" contains the lesson "Write a request Claude can work with", which suits the developers' immediate problem with their asks. The next part, "Expand Claude's ownership to larger tasks and ongoing work", has two lessons: "Expand what Claude owns" and "Review your team's habits".

Marcus can point the team at the request-writing lesson now, move on to expanding what Claude owns in Claude Tag, and finish with the review of team habits. That review is the last lesson before the 15-minute course quiz.